`allowManagedModsOnly`, the `sec-default` option that limits Claude Code to an organization's mods and the built-in ones, leaves two messages when it keeps a mod out. The debug log gets:

```
mods are limited to your organization's by policy (allowManagedModsOnly); <plugin> was not loaded
```

The CLI's own line appears in `/plugin`, and on screen where the session hot-reloads the mod's folder or the mod was running:

```
hooks module left out by cc-plugin-sec-default
```

In a plain `-p` run both lines go to the debug log alone, and the mod still is not loaded.